**Where do I find the Slack channel ID for a channel I read with Anthropic's Terraform provider?**

Look in the read-only `slack` block of the `anthropic_beta_claude_tag_slack_channel` data source, which describes a Slack channel set up for Claude Tag. That block holds the identifiers Slack itself assigns. `slack.channel_id` is Slack's identifier for the channel and begins with `C` or `G`, as in `C0456EFGH`. `slack.workspace_id` is Slack's identifier for the workspace that contains the channel and begins with `T`, as in `T0123ABCD`. Neither is the data source's top-level `id`, which is the channel's identifier starting with `slch_`.